**I've used desktop GIS software for years, and a colleague mentioned GIS Cloud with Claude. How is working that way supposed to differ from what I do now?**

The difference is who does the clicking. GIS Cloud's Claude marketplace listing describes it as an AI-native, cloud GIS platform. In place of stepping through the menus of a desktop GIS, you describe the result you want and Claude carries it out. According to the listing, Claude can act across your whole GIS Cloud account, and the coverage spans the full lifecycle, starting with field data capture and continuing through maps, analysis, apps and reports.